# Pairing session: two `Verified` lines on an MCP tunnel release

Mara and Teo are checking a Claude Enterprise MCP tunnel release with cosign 3 or later. This is the script, shown with placeholders where Teo put his digests:

```bash
(
  set -- \
    --certificate-identity-regexp '^https://github\.com/anthropics/(mcp-gateway|tunnel)/\.github/workflows/publish\.yml@refs/heads/main$' \
    --certificate-oidc-issuer https://token.actions.githubusercontent.com
  for REF in \
    us-docker.pkg.dev/anthropic-public-registry/charts/tunnel@<chart-digest> \
    us-docker.pkg.dev/anthropic-public-registry/images/tunnel-gateway@<gateway-digest> \
    us-docker.pkg.dev/anthropic-public-registry/images/tunnel-client@<client-digest>
  do
    cosign verify "$@" "$REF" > /dev/null &&
      cosign verify-attestation --type slsaprovenance1 "$@" "$REF" > /dev/null &&
      echo "Verified $REF" || exit 1
  done
)
```

**Teo:** It printed `Verified` for the chart and for `tunnel-gateway`, then stopped. Is two out of three enough to begin?

**Mara:** No. With fewer than three lines, we don't deploy the release. The "Verification fails" guidance is where we look for the fix.

**Teo:** What does each line prove?

**Mara:** That both commands succeeded for that reference: `cosign verify` for the signature, and `cosign verify-attestation --type slsaprovenance1` for the provenance.

**Teo:** Suppose the signing identity is different now. Do I edit the pattern myself?

**Mara:** You take the new `--certificate-identity-regexp` value from the MCP tunnel releases page, which publishes it if the identity changes.

**Teo:** I could grab another `tunnel-client` digest from the registry and see whether it passes.

**Mara:** Passing wouldn't tell us it's the right release, because older signed releases clear the signature check as well. The chart version and all three `sha256:` digests come from the releases page.

**Teo:** And once we get three lines?

**Mara:** We deploy by exactly those digests, and use the same version and digests wherever later steps have placeholders.